**How Claude in Chrome reaches analytics data**

Claude in Chrome relies on browser use, meaning that it navigates web tools through the browser sessions the user already has. When the user is logged into Amplitude and Mixpanel, Claude can open the same dashboards and reports that the user sees. No API keys are needed, and there are no integrations to configure. The extension is available to all paid plan users.